**Any downside to a big `max_jwt_lifetime_seconds`? What if a token leaks?**

*I'd like to set the limit high on our Microsoft Entra issuer for the Claude API and forget about it. It only affects validation, so I figure it's harmless.*

It has a security cost. That field on the Anthropic federation issuer sets the longest Entra token lifetime that is accepted, and a longer accepted lifetime keeps a leaked Entra token exchangeable for an Anthropic access token for longer. If an Entra token does leak, disable the federation rule, which is the record that matches token claims to your service account. As a standing control, keep the rule's match on `oid` (the managed identity's object ID) tight, since it limits which identities can exchange a token.